**Q: Carta Healthcare's Lighthouse is built on Claude and does clinical abstraction. Do I have that right?**

Yes. Lighthouse is Carta Healthcare's clinical data abstraction platform, and it uses Claude. Clinical data abstraction is the job of turning patient records into registry-ready data, which trained abstractors do by reading charts, interpreting physician notes and reconciling conflicting documentation. Anthropic's April 8, 2026 article on Carta Healthcare says that Lighthouse uses Claude to reason across clinical documentation the way a trained abstractor would. The article lists the company's stack as Claude in Amazon Bedrock and does not name a specific Claude model version.